Up to 24 hours after its last use is how long a JSON schema can remain cached when it is sent to Claude for JSON outputs or in a tool with `strict: true`. Nothing but the schema is cached: neither the prompt nor Claude's output is stored. These are the terms of the qualified zero data retention (ZDR) eligibility of Claude structured outputs, which also carries restrictions for Covered Models.